A summary that leaves out a critical legal detail, one that misreads the context, and one that uses the wrong legal terminology are all worth saving if you intend to train Claude on your own legal summarization data. Each is a case of inadequate output, and gathering such cases comes before any dataset is compiled or any retraining is run. This collection work is the "identify errors" step, which opens the process of fine-tuning Claude. Amazon Bedrock is the only route to fine-tuning for now.